**Reacting to any write to a file in Claude Code**

Matching file-editing tools such as `Edit` or `Write` in a PreToolUse hook ties the hook to those tool calls. When the goal is to respond to a particular file changing on disk regardless of what modified it, Claude Code provides a different event, FileChanged. Its hooks fire once the change has already happened and return no decision, which means stopping the write is beyond their reach.